**Can I hand `input.url` straight to my browser library? I figured the Anthropic SDK normalizes it into a full URL first.**

It doesn't arrive normalized. In the beta browser toolset of the Python and TypeScript SDKs, a driver's `navigate` method gets `input.url` as one of four things: `"back"`, `"forward"`, `"reload"`, or a URL that your URL policy (the check you configure for `navigate`) allowed. The URL is passed just as Claude wrote it, so it can be a bare `example.com` without a scheme. In Anthropic's example driver, the backend's `goto` prepends `https://` to a URL that doesn't start with a scheme, and the example URL policy does the same before checking the host. Your driver also has to handle the three history and reload keywords.